**Claude for Healthcare**

Claude for Healthcare is one plugin, published in Anthropic's GitHub repository anthropics/healthcare, that gathers skills for healthcare work into a single bundle. A skill is a procedure Claude reads, made of steps, templates and domain reasoning. The bundled skills serve payers, providers, pharma, researchers and general engineering. Each one loads only when it is relevant, which keeps the bundle cheap. The plugin's README sums up the intended use as "install once, use what applies to you." The plugin is marked experimental and is not validated for clinical use.